**A postponed action that came back refused**

Emeka's deployment agent holds risky actions until a manager has looked at them. On a day with a flaky connection, one held action was refused outright, and the log showed that Claude had been told to try it again by itself.

The hold is a `PreToolUse` hook, which runs before a tool call, in the Claude Agent SDK for TypeScript. Version 0.3.349 changed how a call that such a hook defers is handled in one case. If a non-streamed response, as after a failed stream, holds other calls too, the deferred call is refused and Claude is told to retry it alone.

Both conditions have to be present: the response was not streamed, and it contained other tool calls. Emeka adjusts his monitoring to treat this refusal as expected and to watch for the call being retried alone.